**From filing tickets to building tools: Austin Lau and Claude Code**

Austin Lau, a growth marketer at Anthropic, had never written a line of code before Claude Code launched. Anthropic's article of January 26, 2026 on its Growth Marketing team says that for most of his career he assumed certain things were beyond his reach. Getting a tracking pixel installed meant asking an engineer, and getting a custom workflow built meant filing a ticket with support.

His Figma plugin shows what changed. The plugin generates variations of an ad creative with a single click, replacing repeated copying and pasting between Figma and Google Docs. To build it, Lau pointed Claude Code to the Figma API docs that already existed. Working from that documentation, Claude carried out its own research and produced a prototype that he could experiment with. The prototype barely worked, yet it was enough to prove the concept he had in mind, and it eventually led to a functional product.

Lau puts the shift in terms of who can do the building. "I would say a few years ago, if you had an idea to build something like this workflow, you would probably need a team of engineers to help support you on it," he says. With a tool like Claude Code, he adds, a non-technical marketer can go out and build these things, so "the gap between 'I wish this existed' and 'I can actually build this myself' is actually much smaller than people realize."

By the time of the article, he had demoed his workflows to colleagues and customers. According to Anthropic, all of them reacted the same way: "why haven't we done this?"